Screen resolutions written as width and height arrays can't serve as the fixed choices for a field in Claude structured outputs. The Claude API rejects complex types in that position with a 400 error:

```json
{ "enum": [[1920, 1080], [1280, 720]] }
```

Rewriting the choices as strings, such as `"1920x1080"` and `"1280x720"`, makes the schema valid, and the output then matches a listed value exactly. Numbers, booleans, and nulls qualify as well. This limit applies to `enum` and `const`. Claude 5.5 and earlier models differ on some rules and limits.